On certain Claude models, the summary of thinking is held until the reasoning is complete, so a streaming program prints it only after a pause. An application that sets `display` to `"summarized"` in a Claude API request and expects the summary to start immediately will see that delay on Claude Opus 5.6 and on Claude Sonnet 5.6, the two models whose thinking summaries arrive after the reasoning ends.